**Lab exercise: list message batches two ways with the Anthropic C# SDK**

*Goal.* Read a paginated list from the Claude API, first page by page and then item by item, on a client with a raised retry count.

*Step 1: set up the client.* Left unconfigured, the SDK makes up to three attempts per request: the original plus two retries. It retries connection errors, timeouts, 408 Request Timeout, 409 Conflict, 429 Too Many Requests and 5xx server errors. Raise the retry count to three with `MaxRetries`.

```csharp
using System;
using Anthropic;

AnthropicClient client = new() { MaxRetries = 3 };
```

To change the count for only one method call, you would instead write `client.WithOptions(options => options with { MaxRetries = 3 })` in front of that call, for example before `.Messages.Create(parameters)`.

*Step 2: page manually.* Print a marker at each page boundary. `Items` gives the current page's contents, `HasNext()` says whether another page exists, and `Next()` fetches it.

```csharp
var page = await client.Messages.Batches.List();
while (true)
{
    Console.WriteLine("--- page ---");
    foreach (var item in page.Items)
    {
        Console.WriteLine(item);
    }
    if (!page.HasNext())
    {
        break;
    }
    page = await page.Next();
}
```

*Step 3: page automatically.* `Paginate` hands back an `IAsyncEnumerable` covering all results and loads more pages as the loop needs them.

```csharp
var first = await client.Messages.Batches.List();
await foreach (var item in first.Paginate())
{
    Console.WriteLine(item);
}
```

*Check your understanding.* Which version suits code that works on one page at a time? Step 2, because your code decides when the next page is requested. Step 3 suits code that only wants every item.